A contractor has sent Bao a rewritten version of an API file. Before accepting it, he needs to know what changed in behavior, what else is affected and where reviewers should look.

The `/compare-files` example from the command-development skill in the plugin-dev plugin (anthropics/claude-plugins-official) is a Claude Code slash command for this. Stored as `.claude/commands/compare-files.md` with `argument-hint: [file1] [file2]`, it is run with two paths:

```
> /compare-files src/old-api.ts src/new-api.ts
```

The body tells Claude to analyze four areas. Differences are lines added, removed and modified. Functional changes are breaking changes, new features, bug fixes and refactoring. Impact covers affected components, required updates elsewhere and migration requirements. Recommendations name code review focus areas, testing requirements and documentation updates needed. The final instruction is "Present as structured comparison report."